**How `!fast` affects the session's model**

In Claude Tag, `@Claude !fast` turns on fast mode (faster output, higher cost per token), and it can change the model too, because fast mode runs on Opus models. A session already on an Opus model remains on that same model. A session on a different model, such as Sonnet, gets moved to the newest Opus model you can use. One condition applies either way: replies only become faster if the Opus version the session ends up on supports fast mode.